**Competitive analysis presentation workflow in Claude**

The competitive analysis presentation workflow uses Claude to compare companies within a sector and identify the most attractive investment opportunity. It applies to any sector where comparable metrics exist. Retrieval starts with the S&P Global integration, which may require a separate subscription or API key: market cap, P/E ratios, revenue growth and EBITDA margins for a peer group, for example the SaaS companies CRM, NOW and DOCU. A second request fetches quarterly revenue for the last 8 quarters, which helps separate sustainable growth from temporary momentum.